**PROJECT_NAME in riv2025-long-horizon-coding-agent-demo**

`PROJECT_NAME` is the setting used when launching a new project in Anthropic's archived riv2025-long-horizon-coding-agent-demo repository. According to its CLAUDE.md, the launch repeats the steps for deploying the Canopy demo app, but with `PROJECT_NAME={name}`:

```bash
make update-runtime-env PROJECT_NAME={name}
make reset
```

Before these commands, the Docker image must be rebuilt, because prompts are baked into the image. The remaining steps are to create a GitHub issue referencing the project, trigger the agent workflow and show the monitoring commands.